**Set by** is a column in the **Access from** table of a Claude Tag connector. For a federated connection, meaning a connected gateway, AWS role, Google Cloud identity, or authorization server, the column names the bundle that holds the connection. That is the bundle an admin opens from the **Bundles** tab when deleting the connection from it.